**`navigate` and `input.url`**

`navigate`, a member of the browser toolset in the Anthropic Python SDK, receives `input.url` exactly as the model wrote it. The value may be an address or one of the words `back`, `forward` and `reload`. A driver should interpret the address the way its `url_policy` (your check on each navigation) does. That means adding `https://` when no scheme is present and refusing every other scheme you do not mean to open, including `javascript:`, `view-source:`, `data:` and `file:`.